**The four slash commands of the Domino Data Lab plugin**

The Domino Data Lab plugin for Claude lists four commands whose names begin with a slash:

```
/domino-app-init
/domino-debug-proxy
/domino-experiment-setup
/domino-trace-setup
```

They fall into two pairs, one for web applications and one for tracking and tracing.

In the web application pair, `/domino-app-init` creates and `/domino-debug-proxy` diagnoses. The first offers four framework choices for a new Domino-ready application, namely Vite+React, Streamlit, Dash and Flask, and it configures `app.sh` along with proxy-compatible settings. The second addresses Domino proxy and routing issues in web applications, and its method is to analyze three files for misconfigurations: `vite.config.js`, `package.json` and `app.sh`. The file `app.sh` links the pair, since one command configures it and the other examines it.

The second pair divides by type of workload. Traditional ML is the domain of `/domino-experiment-setup`, which prepares MLflow experiment tracking with auto-logging and unique experiment names. Agents and LLM (large language model) applications are the domain of `/domino-trace-setup`, which prepares GenAI tracing. That command adds `@add_tracing` decorators, `DominoRun` context and imports from the Domino SDK.

Three of the four commands thus set something up, whether an application, experiment tracking or tracing. The remaining command, `/domino-debug-proxy`, is the one that debugs an existing configuration.